**Q: If one subagent writes a file in a Claude Managed Agents session, can another read it? And can they see each other's conversations?**

Yes to the file, no to the conversations. In a multiagent session on Claude Managed Agents (beta), all agents share one sandbox, one filesystem, and the same vault credentials. A file that a test-writing subagent saves sits on the filesystem that a reviewing subagent also uses. Context is what stays separate. Each agent runs in its own session thread, an event stream isolated from the others and holding that agent's own conversation history. So the reviewer can open the saved tests, but the messages that led to them belong to the test writer's thread.